Devon has an empty folder and an idea for a small panel inside Claude Code. Before writing any logic, he wants to know the fewest files he has to create.

What he is building is a Claude Code mod, an extension that can add commands and draw its own interface. A minimal one is a directory, named `gallery` in this example, with two directories inside it: `.claude-plugin` and `hooks`. Three files complete it:

```text
gallery/.claude-plugin/plugin.json
gallery/hooks/hooks.json
gallery/hooks/register.js
```

`plugin.json` is the manifest, holding fields such as the name and version. `hooks.json` names the entry point, for example `{"modules": ["./register.js"]}`. `register.js` contains the JavaScript code. With those saved, Devon starts Claude Code from the directory that holds `gallery`, using `claude --plugin-dir ./gallery`.